Returning a `thinking` block to the Claude API in a later request follows the same rules whether the block contains a summary or short status lines: it goes back unmodified. An app shouldn't strip or rewrite the lines first. No special handling exists for blocks produced with thinking titles, the beta Messages API option `display: "titles"`, since they function as ordinary thinking blocks.